`tool_choice={"type": "tool", "name": "get_weather"}` forces Claude Opus 5 to call the `get_weather` tool. With the Python SDK, the request looks like this:

```python
client = anthropic.Anthropic()

tools = [
    {
        "name": "get_weather",
        "description": "Get the current weather in a given location",
        "input_schema": {
            "type": "object",
            "properties": {"location": {"type": "string"}},
            "required": ["location"],
        },
    }
]

response = client.messages.create(
    model="claude-opus-5",
    max_tokens=1024,
    tools=tools,
    tool_choice={"type": "tool", "name": "get_weather"},
    messages=[{"role": "user", "content": "What's the weather like in San Francisco?"}],
)
```

The `type` value `tool` selects a specific tool, and `name` identifies the definition in `tools` that must be called.